Referring to a document by ID, after uploading it as a separate step, is what the Claude Files API offers a PHP application. The upload call `$client->files->upload()` in the Anthropic PHP SDK hands back an object, here `$file`, and the message content then names that file in a `document` block. This works in SDK 0.43.0 or later without a beta header. The value placed under `fileID` is the object's `id` property.

```php
['type' => 'document', 'source' => ['type' => 'file', 'fileID' => $file->id]]
```